Tomás, an IT administrator, keeps a list of identity IDs to total Claude spending by kind of caller. He can't find any ID to add for the company's federated identities.

They have none. On the Claude API's beta Get Cost By Dimension endpoint, federated identities have no tagged ID, so the `actor_ids[]` filter can't select them. The `actor_types[]` filter selects usage by kind of identity and accepts four values: `api_actor`, `federated_actor`, `service_account_actor` and `user_actor`.

```
GET /v1/organizations/analytics/cost?starting_at=2026-04-01T00:00:00Z&actor_types[]=federated_actor
```

For the comparison he wanted in the first place, Tomás can drop his ID list and the filter, and send `group_by[]=actor_type`, which breaks cost out per kind of identity. The call needs an API key with the `read:analytics` scope or an Admin API key.